**Q: Once my app is live on Nimbus Land, is the Claude plugin done, or does it help with operations too?**

It continues past deployment. The Nimbus Land listing says Claude keeps the app running, and it names the jobs involved:

- checking the app's status
- reading logs, errors and build logs
- setting environment variables, with secret values staying masked
- rebuilding the app
- running one-off commands such as migrations

If a deployed app started failing, for example, you could ask Claude to read the errors and build logs, change an environment variable and rebuild. The listing adds that tools which change things ask first.